An issuer record in Anthropic's Workload Identity Federation covers exactly one Microsoft Entra tenant, because the tenant ID is part of the issuer URL. An organization federating several tenants with the Claude API creates one record for each. All of them use discovery mode, since Entra publishes an OpenID Connect (OIDC) discovery document at every tenant-specific URL. A record for v2.0 tokens from Azure managed identities looks like this:

```json
{
  "name": "azure-prod-tenant",
  "issuer_url": "https://login.microsoftonline.com/<TENANT_ID>/v2.0",
  "jwks": { "type": "discovery" },
  "max_jwt_lifetime_seconds": 86400
}
```

The `86400` limit keeps a leaked Entra token exchangeable for longer.